"Available integrations" is a table in the practice profile of Anthropic's product-legal plugin (claude-for-legal repository). It lists three connections, each with a status and a fallback for when it is unavailable. Without a launch tracker (Jira, Linear or Asana), the user pastes or links product requirements documents (PRDs) for each review. Without document storage (Drive or SharePoint), review memos are saved locally and seed documents are pulled manually. Without Slack, triage replies are delivered inline instead of posted.